The MCP Server Best Practices reference of Anthropic's mcp-builder skill says that comprehensive testing of an MCP server should cover five areas:

- **Functional testing** verifies correct execution with valid and invalid inputs.
- **Integration testing** tests interaction with external systems.
- **Security testing** validates auth, input sanitization and rate limiting.
- **Performance testing** checks behavior under load and timeouts.
- **Error handling** tests ensure proper error reporting and cleanup.